**On Claude Models on Google Cloud (Anthropic managed), I assumed both Usage and Cost API endpoints would work. Where does cost data come from?**

Only one of the two is available there. Of the legacy Usage and Cost API's endpoints, Claude Models on Google Cloud (Anthropic managed) offers just the usage endpoint, `/v1/organizations/usage_report/messages`. The cost endpoint, `/v1/organizations/cost_report`, is not available on that platform. You have two ways to get cost figures: call the Usage and Cost Analytics API, which is in beta, or open the **Cost** page in the Claude Console.